# Questions about building dashboards on Claude API spans

The Claude API sends OpenTelemetry spans for model requests and tool use to *destinations*, which are OTLP endpoints registered for an organization.

**Why does my dashboard count one request twice?**
Delivery is at least once, so a destination may get several copies of one span. Treat the pair of trace ID and span ID as the key, and keep one record for each pair before you sum anything.

**Will the totals be exact once duplicates are gone?**
They can still run low. Export is best effort: a span may be lost on the way, and the API can't resend a span that was lost.

**My query was written during the beta and reads token usage from `anthropic.compaction` spans. What should it read now?**
To migrate, take a compaction's model and token usage from the `anthropic.model_request` spans nested under the `anthropic.compaction` span.

**Can every team's dashboard have its own destination?**
Only up to a point. An organization is limited to 10 destinations, and disabled ones count toward the 10. One destination can cover many workspaces, since you can select up to 1,000 for it. Its endpoint URL can run to 2,048 characters.

**How do I pause or retire the feed behind an old dashboard?**
Go to the OpenTelemetry settings page in the Claude Console with the **Workspace** filter on **All** and click the destination. Click **Disable** to pause it and **Enable** to bring it back, or choose **Delete** from the **More actions** menu. Either disabling or deleting ends deliveries within about a minute. To change settings instead, edit them on that page and click **Save**.